Whether a follow-up agent session can avoid re-reading the original documents depends on the quality of the notes left for it. Thorough, well-organized notes can stand in for those documents, while thin or messy ones send the agent back to read them again. Persistence alone therefore does not guarantee a saving, and the agent's decisions about what to record determine the benefit. This caveat applies to the Claude API's memory tool, type `memory_20250818`, and the files it keeps in `/memories`.